# Pull request: live preview and guarded parsing for the `write_query` tool

**Change.** This Python SDK patch enables fine-grained tool streaming on the Claude API (tool input sent unbuffered and unvalidated) for `write_query`, using `claude-opus-5-6`. The flag `eager_input_streaming` sits at the top level of the tool dictionary passed in `tools=[...]`.

```python
import json
import anthropic

client = anthropic.Anthropic()
raw = ""  # assumes a single tool call

with client.messages.stream(
    model="claude-opus-5-6",
    max_tokens=65536,
    tools=[{
        "name": "write_query",
        "description": "Store a SQL query",
        "eager_input_streaming": True,
        "input_schema": {
            "type": "object",
            "properties": {"sql": {"type": "string"}},
            "required": ["sql"],
        },
    }],
    messages=[{"role": "user", "content": "Write and store a monthly sales query."}],
) as stream:
    for event in stream:
        if event.type == "input_json":
            print(event.partial_json, end="", flush=True)
            raw += event.partial_json
    final_message = stream.get_final_message()

try:
    parsed = json.loads(raw)
except json.JSONDecodeError:
    parsed = None

inputs = [b.input for b in final_message.content if b.type == "tool_use"]
```

**Notes for reviewers.**

- The event loop needs no new format, because fragments use the same Streaming messages events as standard tool use.
- Each `input_json` event is printed for the preview and appended to `raw`. The complete input is also available as `input` on the `"tool_use"` blocks of the final message, which is fetched before the `with` block closes.
- The `try` is required: the joined string may be invalid JSON. A response ending with stop reason `max_tokens` is one cause, since it can truncate a parameter midway.

**Follow-up.** When `parsed` is `None`, the unparseable input can be returned to Claude; that path is a separate patch.

**If this tool becomes strict.** The preview may then update in larger chunks or only once, when the call ends, and the block can remain open with its input cut short. Execution must wait for stop reason `tool_use`, and an open block must never be sent in the next request.